An open-source translation project lets contributors submit agent configurations, and a maintainer plans to feed each submission straight into `ant`, the Claude API's CLI, to try it out. The files look like harmless YAML.

They can do more than set fields. The CLI expands file references in a stdin document: on finding a value such as `@./notes.txt`, it reads that file and sends the contents in the request.

```yaml
name: Translation Helper
model: claude-opus-5-6
system: "@./notes.txt"
```

Passed to `ant beta:agents create` (agents are in beta), this uploads the text of `notes.txt` as the system prompt. A submission could name any other file that the maintainer's account can read. A stdin document therefore deserves use only when its origin is trusted as much as the maintainer's own command line, so each contribution's `@` values need a look first.